Before shipping, an operations engineer needs proof that his agent really reports each successful tool run to an outside URL. His first test prompt was a plain greeting, and nothing arrived.

His callback is a webhook hook in the Claude Agent SDK, and it belongs under `PostToolUse`, the event that fires after a tool call succeeds. Confirming it takes three steps: register the callback under `PostToolUse`, point the webhook URL at an endpoint he can watch, and send a prompt that uses a tool. In TypeScript, with `webhookNotifier` as his callback:

```typescript
for await (const message of query({
  prompt: "Refactor the auth module",
  options: {
    hooks: {
      PostToolUse: [{ hooks: [webhookNotifier] }]
    }
  }
})) {
  console.log(message);
}
```

If the hook fires, the watched endpoint receives a POST containing the tool name and a timestamp.